Mismatched authentication, scopes and endpoints, and a failed implementation, are what follow from picking the wrong Zoom Team Chat integration type at the start. Two types exist, and one cannot stand in for the other: the user type is the Team Chat API, and the bot type is the Chatbot API. This warning comes from `build-zoom-team-chat-app`, the Team Chat reference skill of the Zoom plugin in the knowledge-work-plugins GitHub repository from Anthropic.